A client listing a session's threads through the beta Managed Agents API of the Claude API on Amazon Bedrock can tell that it has reached the end because the response no longer contains a cursor. While more threads remain, List Session Threads returns an opaque string that begins with `page_`, followed by one or more letters, digits, underscores or hyphens (pattern `^page_[A-Za-z0-9_-]+$`). That string is the `next_page` field, and it is left out of the final response. A sample value appears as:

```json
"next_page": "page_N"
```